Sofia, a technical writer, notices other models at work in her Claude Code session: Sonnet while she customizes the status line, and Haiku when Claude reads a web page. She chose neither.

Two built-in helper agents account for this. The statusline-setup agent is the one Claude uses when you run `/statusline` to configure your status line, and it runs on Sonnet. The web-fetch agent is used when Claude reads a web page, in sessions that use this subagent. It runs on Haiku, and when it can't use Haiku it runs on the model of the conversation that starts it.

Sofia doesn't need to create either one, since built-in subagents are registered by default in interactive sessions. Both inherit her parent conversation's permission rules.